**`match` and `transform` hooks in MCP Events**

`match` and `transform` are the author-supplied hooks for broadcast emit in the non-normative SDK guidance of SEP-3415, the Model Context Protocol (MCP) Events Extension (2026-10-05). `match(ctx, event, arguments) -> bool` decides whether a subscription gets the event; without it, every subscription for that event name does. `transform(ctx, event, arguments) -> event` shapes the payload, for example applying `redact_pii` or honoring an `expand` argument; without it, the event goes out as emitted. `ctx` holds the subscription's principal and request metadata. In Python:

```python
@server.event(name="incident.created", ...)
class IncidentCreated:
    @staticmethod
    def match(ctx: Context, event: Event, arguments: dict) -> bool:
        sev = arguments.get("severity")
        return sev is None or event.data["severity"] == sev

    @staticmethod
    def transform(ctx: Context, event: Event, arguments: dict) -> Event:
        if arguments.get("redact_pii"):
            return event.replace(data={**event.data, "reporter": None})
        return event
```